Terraform can identify a User of an Anthropic organization either by ID or by filters. When the ID is known, it goes in the String argument `user_id`. Filtering uses `find_one_by`, a nested Attributes argument. These are the two optional arguments of `anthropic_organization_user`, a data source in the Anthropic Terraform provider, which is in public beta.

```hcl
data "anthropic_organization_user" "example" {
  find_one_by = {
    email = "user@example.com"
  }
}
```